**Agent update rejected with `conflict_error`, though my JSON is valid. Why?** *A teammate and I both edit the same agent. I assumed any rejected update meant a malformed payload.*

A malformed payload produces a different error, 400 `invalid_request_error`. In Claude Managed Agents (beta), `conflict_error` comes with HTTP 409 and means the request disagrees with the state that the resource is in right now. Updating an agent with a stale `version` is one example, and it fits your setup: if the `version` you sent is out of date, the update fails this way however well-formed it is. Check the agent's current state, for instance with `client.beta.agents.retrieve` in Python or TypeScript. In code, recognize this case by status 409 and never by the error's `message`, since that text can change.